Pausing an agent is a control on a self-hosted Claude Managed Agents server. A pause interrupts the sessions that the agent is running, and the server refuses new work for that agent until someone unpauses it. It fits the moment when an agent misbehaves and nobody yet knows why, such as a dependency-update agent that begins deleting files and pushing to other branches. The pause has a limit: it can't stop a compromised sandbox, so you might have to stop that sandbox as a separate step.